**Briefing: Claude Code at Syracuse University**

*Basis.* These points come from Jeff Rubin, Senior Vice President and Chief Digital Officer at Syracuse University, speaking in Anthropic's customer Q&A about the university's Claude rollout. They describe the situation at the time of that interview.

*Demand.* Rubin named Claude Code, Anthropic's coding tool, as "the number one request we get from our community every single day."

*Status.* Access was at the pilot stage. The university had just turned Claude Code on for its IT staff, and Rubin said the uptake had been immediate.

*Who was using it.* By Rubin's account, developers were not the only users. He described one of the university's classroom development people, a person who doesn't know Python, shutting his conference room door and starting a Claude Code session to prototype control system software. Only one week had passed since the tool was switched on. Rubin said an episode like this makes you think, "Okay, this is real."

*Licensing.* Syracuse was working with Anthropic on a consumption-based licensing model, that is, one based on usage. Rubin gave its purpose as letting the entire university use whatever Anthropic releases, without having to renegotiate each time something new comes out. He presented the model as work in progress with Anthropic and not as a finished agreement.